**I'm new to Anthropic's algorithmic-art skill. After Claude writes the philosophy, how is my actual request supposed to show up in the artwork?**

It enters through a step called "deducing the conceptual seed." The algorithmic-art skill in anthropics/skills marks this as a critical step: before implementing the algorithm, Claude is told to identify the subtle conceptual thread in the original request.

That concept is then embedded as a subtle, niche reference within the algorithm itself, woven into its parameters, behaviors and emergence patterns. The skill describes the reference as "not always literal, always sophisticated." It divides the labor this way: the algorithmic philosophy, meaning the written aesthetic vision behind the piece, "provides the computational language," and the deduced concept "provides the soul."